# How to run several prompts against a custom tool in the Python Claude Agent SDK

Assume `converter_server` holds a custom tool named `convert_units`, a function defined with the `@tool` decorator and wrapped in an in-process MCP server:

```python
converter_server = create_sdk_mcp_server(
    name="converter", version="1.0.0", tools=[convert_units]
)
```

1. Build a `ClaudeAgentOptions` object and register the server in `mcp_servers` as `"converter"`.
2. Pre-approve the tool by putting `mcp__converter__convert_units` in `allowed_tools`.
3. Iterate over `query(prompt=prompt, options=options)` with `async for`.
4. For every `AssistantMessage`, walk through `message.content` and print `block.name` and `block.input` for each `ToolUseBlock`, the block that records a tool call.
5. Print `message.result` once a `ResultMessage` arrives with `subtype` equal to `"success"`.
6. Put `try`/`except` inside the prompt loop.

```python
import asyncio
from claude_agent_sdk import (
    query,
    ClaudeAgentOptions,
    ResultMessage,
    AssistantMessage,
    ToolUseBlock,
)


async def main():
    options = ClaudeAgentOptions(
        mcp_servers={"converter": converter_server},
        allowed_tools=["mcp__converter__convert_units"],
    )
    prompts = ["Convert 100 kilometers to miles.", "What is 72°F in Celsius?"]

    for prompt in prompts:
        try:
            async for message in query(prompt=prompt, options=options):
                if isinstance(message, AssistantMessage):
                    for block in message.content:
                        if isinstance(block, ToolUseBlock):
                            print(f"[tool call] {block.name}({block.input})")
                elif isinstance(message, ResultMessage) and message.subtype == "success":
                    print(f"Q: {prompt}\nA: {message.result}\n")
        except Exception as error:
            print(f"Call failed: {error}")


asyncio.run(main())
```

Step 6 is needed because a single-shot `query()` raises an exception after it yields an error result. The `elif` branch prints successful results only, so the `except` clause is where a failure gets reported. Since the `try` block surrounds one prompt's iteration and not the whole list, the loop then moves on to the next prompt. The message and block classes all come from the `claude_agent_sdk` package.